An AI assistant's record of ongoing work can end up spread over scattered markdown files. One alternative offered in the Claude marketplace is a structured SQLite database in which the assistant follows projects, epics, tasks, subtasks, notes and decisions from one session to the next. The plugin that provides this database is Saga — Project Tracker for AI Agents, whose listing puts the change as "No more scattered markdown files."